**Knowing which user owns stored elicitation state on a remote MCP server**

A remote Model Context Protocol (MCP) server that saves state while eliciting information from users has to determine which user each piece of state belongs to. The 2026-07-28 MCP specification fixes where that identity comes from: whenever possible, it MUST come from the credentials obtained in the OAuth flow between the MCP client and the MCP server. That flow is called MCP authorization, and the `sub` claim is one example of an identifier derived from its credentials.